Renée leads developer tooling at a company on the Claude Enterprise plan. She restricted models through Claude Code's `managed-settings.json`, and the restriction holds in terminals. Then a developer starts a cloud session and picks a model she thought she had removed.

Managed settings for models apply only to local Claude Code sessions in the terminal or IDE. They don't apply to cloud sessions or to Claude Code in Claude Desktop, which is why the developer could choose that model.

For consistent behavior across all Claude Code surfaces, Anthropic recommends using model access settings alone. These Enterprise settings, in Organization settings > Models, control which models members can use and are enforced in Claude Code in the terminal, cloud sessions, and desktop (CLI version 2.1.199 or later). A Primary Owner, an Owner, or a member whose custom role grants the Identity & Access permission can disable the model there.